**Before I pick a model and a cloud, where can I run Claude batch jobs? We may end up on Google Cloud.**

Model choice won't constrain you, because every active Claude model supports the Message Batches API, the asynchronous bulk interface for Messages requests. Examples include Claude Opus 5.6, Claude Sonnet 5.6 and Claude Haiku 5.5.

The feature has stable status on three platforms:

- Claude API
- Claude Platform on AWS
- Claude Models on Google Cloud (Anthropic managed)

For Google Cloud, note the qualifier: the stable status applies to the Anthropic managed offering, so confirm that this is the one you plan to use.